**Q: Writing Rust and PHP services against Claude Models on Google Cloud (Google managed). What's the client, and will it attach the customer's profile ID?**

In Rust you create the client with `vertex::Client`, and in PHP with `Anthropic\Vertex\Client`. Use the latest version. Pass the ID in the client's user profile argument, and the client sends the `anthropic-user-profile-id` header, which is where this platform expects the ID that attributes a request to an end customer.

The SDK client for this platform is `AnthropicVertex`, and the other languages name it as follows:

| Language | Create the client with |
| --- | --- |
| C# | `AnthropicVertexClient` |
| Go | `vertex.WithGoogleAuth()` |
| Java | `VertexBackend` |
| Ruby | `Anthropic::VertexClient` |

Don't move the ID into the request body, and send it only from Google Cloud projects you've linked.